# Design note: a provisioning script for federation issuers

**Goal.** Our script registers OIDC issuers for workload identity federation through the Claude API's beta endpoint `POST /v1/organizations/federation_issuers`. This note records how it handles input, naming and archived issuers.

**Input.** Each config entry must supply `issuer_url` and `name`, the only two required body parameters. `issuer_url` is a non-empty string holding the `iss` claim value to match. The script sends `check_jti`, `jwks` and `max_jwt_lifetime_seconds` only when an entry sets them, since all three are optional. The `anthropic-version` and `anthropic-beta` headers are optional too. A minimal body looks like this:

```json
{"issuer_url": "https://token.actions.githubusercontent.com", "name": "github-actions"}
```

**Naming.** The administrator chooses `name`, a slug made of lowercase letters, digits and hyphens, between 1 and 255 characters long. The script validates this before sending. Because no two issuers in an organization may share a name, a duplicate produces HTTP 409, which the script reports as "name already in use".

**Reachability check.** Whether the issuer URL must be reachable depends on `jwks.type`, which selects how signing keys are obtained. For `discovery` with no `discovery_base`, Anthropic fetches the discovery document, so the issuer URL must be publicly reachable over HTTPS, and the script warns if it is not. For `explicit_url` and `inline`, the script skips the check, because Anthropic does not fetch the issuer URL and only matches it as the JWT's `iss` claim.

**Archived issuers.** The script flags any issuer object whose `archived_at` is non-null. All workload identity federation rules referencing such an issuer reject token exchange, so the script never treats it as a working registration.